Deploying the TypeScript MCP server for Claude Managed Agents so that claude.ai can use it comes with a warning about order. The quickstart's CLAUDE.md, in anthropics/claude-quickstarts, says that a user on the HTTP path should not skip the part titled "What the token can reach", and that one setting has to be in place before any deployment happens. That setting is `ALLOWED_AGENT_IDS`.